**Q: When is the status-report skill in Anthropic's Operations plugin the right tool?**

Its description names four situations. One is writing a weekly or monthly update for leadership. Another is summarizing a project's health with a green, yellow or red status. A third is surfacing the risks and decisions that stakeholders need to pay attention to. The last is, in the skill's own words, "turning a pile of project tracker activity into a readable narrative." If your Friday task is to condense a week of tracker activity into something a leader will read, that matches two of the four. The skill is invoked as `/status-report` and lives in the anthropics/knowledge-work-plugins repository on GitHub.